**We've defined the kind of company we sell to best. Can RocketReach in Claude find more companies like that, even by the software they use?**

Yes. The RocketReach connector for Claude can find companies that match your ideal customer profile, which is the description of the type of company you most want as a customer. Tech stack, the set of technologies a company uses, is one of the matching criteria. The full list given in RocketReach's Claude marketplace listing is industry, headcount, revenue, funding, growth, location and tech stack. The listing also says the service searches 60M companies.